**Q: We run a handful of bots that open pull requests, including one that imports patches from an external mirror. Any reason not to let PR Steward work on all of them?**

Be selective. List a bot for PR Steward, in the repository's `.claude/skills/steward/SKILL.md` file, only if you trust its pull requests as much as those of a teammate with write access. Your import bot is the kind to omit: a bot whose pull requests carry outside contributors' commits, such as a mirror or import bot, shouldn't be listed. Keep in mind that PR Steward checks out a pull request's branch to reproduce a failing check and can run the repository's installs, builds, and tests on it.